Questions about a person's own ancestors, grandparents, parents or relatives, or about starting or growing a family tree, fall within the described scope of one component in a Claude marketplace plugin. The description extends to anything concerning that person's family, family history or genealogy. The component is listed as ancestralfire, in lowercase, and it comes included with the AncestralFire plugin.